**Q: Another contributor and I can't agree on the technical approach in an MCP pull request. Who breaks the tie, and how long does it take?**

Take it first to the Maintainer in scope, meaning the steward of the area that the pull request touches. If that doesn't settle it, the second escalation in the Model Context Protocol (MCP) project is a Core Maintainer. The response time is 5 business days.

The first stop changes with where the technical disagreement arises. In a working group it is the WG Lead, who leads that group, and in an interest group it is the IG Facilitator, who facilitates that group. In all three settings the second escalation is a Core Maintainer and the response time is the same 5 business days.